**Test plan: a parser for Messages API responses (Python)**

Our parser turns a Claude Messages API response into an internal record. The base fixture is the JSON for the smallest useful call, `anthropic.Anthropic().messages.create(...)` with `model="claude-opus-5-6"`, `max_tokens=1024` and one message, `{"role": "user", "content": "Hello, Claude"}`.

```python
fixture = {
    "id": "msg_01XFDUDYJgAACzvnptvVoYEL",
    "type": "message",
    "role": "assistant",
    "content": [{"type": "text", "text": "Hello!"}],
    "model": "claude-opus-5-6",
    "stop_reason": "end_turn",
    "stop_sequence": None,  # null in JSON
    "usage": {"input_tokens": 12, "output_tokens": 6},
}
```

**Case 1: content is a list.** The request sent a plain string, which requests allow alongside arrays of blocks. A response has an array of blocks, so the parser must iterate over `content` and never treat it as text.

**Case 2: metadata survives.** Check that `id`, `type`, `role` and `model` are copied, that `stop_reason` reads `"end_turn"`, and that a null `stop_sequence` causes no crash.

**Case 3: token counts.** The record takes 12 from `usage.input_tokens` and 6 from `usage.output_tokens`.

**Case 4: refusal.** When `stop_reason` is `"refusal"`, the response also includes a `stop_details` object that identifies the policy category behind the refusal. The parser must keep that object.

**Case 5: model independence.** `stop_details` accompanies refusals on every model, so case 4 must not branch on `model`. Repeat it with each supported ID outside the Claude 4 series:

- `claude-fable-5-2`, `claude-fable-5-1`, `claude-fable-5`
- `claude-mythos-5-2`, `claude-mythos-5-1`, `claude-mythos-5`, `claude-mythos-preview`
- `claude-opus-5-6`, `claude-opus-5-5`, `claude-opus-5`
- `claude-sonnet-5-6`, `claude-sonnet-5-5`, `claude-sonnet-5`
- `claude-haiku-5-5`